**Deployment runs (`drun_…`) in Claude Managed Agents**

A deployment run is the record of one firing of a Claude Managed Agents scheduled deployment. Its ID starts with `drun_`, and it states how it was triggered:

```
trigger_context:{type:"schedule"|"manual", scheduled_at}
GET /v1/deployment_runs?deployment_id=…
```

A successful run carries a `session_id`. A failed one carries an `error.type`, for example `environment_archived_error`, `agent_archived_error` or `session_rate_limited_error`. The `GET` call lists runs and accepts the filter `has_error=true`. A rate-limited trigger is recorded without an immediate retry, and the next attempt comes at the next occurrence.